At a logistics company, the route-planning group switched on the storing of prompts and responses in Amazon Bedrock a while ago so that it could use Claude Fable. Now a second group in the same AWS account is adding Claude Opus 5.6 to a tool that summarizes warehouse shift notes. They assume the earlier switch affected only the other group's model.

That assumption is wrong. When an AWS account already has Bedrock data retention turned on, prompts and responses for Claude Opus 5.6 are retained as well. The setting reaches across the whole AWS account, in each region where someone set it. A project can additionally carry a setting of its own.

To know what happens to the shift-note traffic, the second group should check whether retention was set in the region it calls from, and whether its project has a separate setting.